**Q: I'm new to this. What kinds of things can I ask Claude once the Google Drive connector is on?**

You can ask it to find, read, list, and create files. With the Google Drive connector turned on in a Claude conversation, these requests all work:

* Find the design brief for the onboarding project in my Drive and summarize the open decisions
* Read the Q3 budget spreadsheet and tell me which lines are over plan
* What files have I worked on in the last week?
* Create a file in my Drive with the summary you just wrote

There's no need to start a new chat for each request. Stay in the same conversation to ask about a different file or about a detail in the one Claude just read. Claude reaches only the files that your own Google account can open.